**I put my text after the tool results, as usual. Why `was found without a corresponding ... block`?**

*Claude API. The last response had `stop_reason` `tool_use`, with calls to my own tools plus a server tool. My `tools` array is unchanged.*

Putting results first isn't sufficient in this situation. A server tool is still waiting to run: its `server_tool_use` or `mcp_tool_use` block has no result block. With the tool still defined and a previous `stop_reason` of `tool_use`, the error means that your user message had content after the `tool_result` blocks.

Remove the trailing text. Send only `tool_result` blocks, one for each client `tool_use` block, meaning each call to a tool that your application runs.